### Passing `max_list_cost` to a Messages API call

*A teammate showed me a `budget` object with `max_list_cost` that stops Claude at a dollar amount. I make ordinary Messages API requests. Which field does it go in?*

None of them. That object is a session budget, a beta feature of Claude Managed Agents. You attach it when you create a Managed Agents session, and the platform stops issuing new model requests once the session's cost at public list rates reaches the cap. The Messages API doesn't offer session budgets.

On the Messages API, use task budgets instead. They work differently: a task budget is counted in tokens and is advisory, something the model uses to regulate itself within one agentic loop. It is not a platform-enforced dollar ceiling.